**Briefing: what feeds supplier-quote-request**

*Subject:* the inputs of `supplier-quote-request`, the skill in Anthropic's Claude for Manufacturing plugin that prepares requests for quote to suppliers.

**Triggers.** A run can begin with a direct request. It can also begin from another skill: `root-cause-capa` hands over an approved flag that a nonconformance was supplier-caused, while `quote-build`, `rfq-to-quote` or the estimator can pass an outside process or bought-in item on a quote, identified by inquiry reference, line and operation.

**Conditions on a flag.** Two defects make the skill block. An unapproved flag is not acted on and is instead reported as a finding in need of an owner, since calling something supplier-caused is a commercially significant claim and a human must own it before sourcing starts. A flag lacking `part_revision` blocks as well, as the check of the drawing revision against the item master has no way to clear without that value.

**Connected systems.** From an ERP system, either Oracle NetSuite or Infor M3, the skill reads the item master, usage history, vendor records and purchase-order history. Microsoft 365 supplies drawings, specifications, templates and supplier replies. Neither is mandatory, because the skill also runs on an uploaded drawing with quantities and bids pasted in.

**Plant configuration.** The `onboarding` skill captures `## Plant context`, which provides the standard quality clauses and terms. Its `### Approved suppliers` subsection lists approved suppliers by commodity.

**Event state and bids.** Progress on a sourcing event is read from the Open work page's `## Sourcing events` block or from a table pasted by the buyer. Bids are accepted as PDFs, spreadsheets, pasted text or supplier emails, the last read from Microsoft 365 on a read-only basis.